**`mcpScheduledTaskApprovalLifetimeDays` in Claude Desktop**

`mcpScheduledTaskApprovalLifetimeDays` limits how many days a scheduled task in Cowork or the Code tab may reuse a lasting approval for an MCP (Model Context Protocol) tool before it asks again. Claude Desktop added the key for third-party (3P) deployments in v2.7032.0 (2026-09-22). The lasting option is offered even while persistent tool approvals are turned off. Setting the key to `0` removes that option.